Choosing what to build with AI depends on knowing which tasks current AI handles well and where it reliably falls short. AI Fluency for Builders, a Claude Academy course, gives product people, engineers and makers that grounding by showing how large language models such as Claude are constructed, the developments behind them, and their predictable limits. This material appears in the lesson "How AI works."